# Worked example: a litigation associate drafts a memo with Claude

Suppose an associate at a firm on Anthropic's commercial terms wants Claude's help with a research memo. The steps below apply the practices that Anthropic suggests legal teams think through.

**Before starting.** The supervising partner rereads the firm's engagement letter and its practice on client consent. Anthropic flags both for review, and ABA Formal Op. 512 is one of several bar opinions that address them.

**While drafting.** The associate frames the questions and directs the work, so that a lawyer stays in the loop. What Claude produces is treated as the attorney's draft and not as a substitute for advice.

**After drafting.** Each authority that appears in Claude's output gets checked against the primary source. The associate then records how AI was used on the memo, following whatever method of documentation the firm has chosen.

**Why these steps.** According to Anthropic, lawyer involvement, verification and documentation express the supervision and competence duties that attach to any tool. The same posture keeps the work on the right side of unauthorized-practice questions, which are surfacing where people use AI tools in place of a lawyer rather than under one.

**What the example does not settle.** Anthropic believes Claude's commercial offerings can be set up by lawyers in a way that maintains privilege and confidentiality, but it does not offer that belief as legal advice. The firm's own counsel has to judge whether this configuration meets the firm's confidentiality, privilege or regulatory obligations.